**Q: What does a curl call for updating a Managed Agents memory on Amazon Bedrock look like? I'm unsure about the headers and how to authenticate.**

A curl request to the beta Update a Memory endpoint on Amazon Bedrock can authenticate with AWS SigV4 request signing, using your AWS credentials:

```bash
curl https://bedrock.$AWS_REGION.amazonaws.com/anthropic/v1/memory_stores/$MEMORY_STORE_ID/memories/$MEMORY_ID \
    -H 'Content-Type: application/json' \
    -H 'anthropic-version: 2026-10-21' \
    -H 'anthropic-beta: managed-agents-2026-04-01' \
    --aws-sigv4 "aws:amz:$AWS_REGION:bedrock" \
    --user "$AWS_ACCESS_KEY_ID:$AWS_SECRET_ACCESS_KEY" \
    -H "x-amz-security-token: $AWS_SESSION_TOKEN" \
    -d '{}'
```

Three headers describe the request: `Content-Type: application/json`, `anthropic-version: 2026-10-21` and `anthropic-beta: managed-agents-2026-04-01`. The `--aws-sigv4` option names the region and `bedrock`, `--user` supplies the access key ID and secret access key, and the `x-amz-security-token` header carries the session token. Replace the empty `{}` body with `content`, `path` or both to change the memory.